To see how your AI security server is doing under Claude Enterprise Inference hooks, match each question to a field. How often is the webhook failing? **Failures per minute** gives a 2-minute average. What share of verdicts are denials? **Block rate** answers, but only with a rollout percentage under 100. When did the breaker last trip? See **Circuit breaker tripped**. What failed? Read **Recent errors**. The overall state is **Endpoint status**: Healthy, Tripped, Not enforcing, or Not configured until you save an endpoint. All five sit in the endpoint health area of the settings page.